`products[]` filters Claude Enterprise Analytics API cost and usage reports by product, and it must include `chat_cowork_unified` for the report to contain usage of Chat and Cowork unified (Cowork's features in claude.ai chat):

```
products[]=chat&products[]=cowork&products[]=chat_cowork_unified
```

The value matters because a user's usage moves from the chat and Cowork figures to the unified figures once they start using the unified experience. Their earlier days stay under chat or Cowork. Total token usage, total cost, and overall active user counts for the organization do not change.